**Charts in Claude Code**

A chart that appears beneath MCP metrics results in Claude Code, or one drawn because the user requested it, comes from a mod that ships built in. Users who don't want the automatic charts can switch them off through `/config`. Pro and Max subscribers on macOS and Linux have the feature, as do Team and Enterprise users on those systems where it is available. The mod is named easel, and it arrived in Claude Code 2.1.330.